**Review checklist for a CIM drafted with cim-builder**

These checks compare a draft Confidential Information Memorandum (CIM) with cim-builder, a skill in the Investment Banking plugin of Anthropic's anthropics/financial-services repository.

**Structure**
- [ ] Eight parts appear in order: Executive Summary, Company Overview, Industry Overview, Growth Opportunities, Customers & Sales, Operations, Financial Overview, Appendix.
- [ ] Executive Summary, Growth Opportunities and Operations run 2-3 pages each. Company Overview, Industry Overview and Customers & Sales run 3-5 each. Financial Overview runs 5-8.

**Growth Opportunities**
- [ ] Organic levers (new products, markets, pricing), M&A or add-on opportunities, operational improvements, technology investments and white space analysis are covered.

**Operations**
- [ ] Organizational structure, key personnel, facilities and geographic footprint, technology and systems, and supply chain and vendor relationships are described.

**Financial Overview**
- [ ] The historical income statement spans 3-5 years.
- [ ] Revenue is analyzed by segment, geography and customer type.
- [ ] An EBITDA (earnings before interest, taxes, depreciation and amortization) bridge and margin analysis are present.
- [ ] Balance sheet overview, cash flow summary, capital expenditure history and working capital analysis are present, plus the management forecast or budget if included.

**Appendix**
- [ ] It holds detailed financial statements, an anonymized customer list, a product catalog and management bios.

**Writing**
- [ ] The tone is professional, factual and compelling but not hyperbolic.
- [ ] The narrative shows why the business is attractive, defensible and positioned for growth.
- [ ] Data supports every claim. The skill's illustration turns "Strong growth" into "Revenue grew at a 15% CAGR from 2021-2024" (CAGR is compound annual growth rate).
- [ ] Charts show financial trends, market size and competitive positioning.